**Summaries that begin with "Here is..."**

A summarization feature may want only the summary, with no sentence announcing it. Those announcing phrases are called preambles. On Claude 4.6 and later models and Claude Mythos Preview, writing the start of the assistant reply to skip them (prefill) causes a 400 error on the last assistant turn. Developers can ask for the output inside XML tags, or state the rule in the system prompt:

```text
Respond directly without preamble. Do not start with phrases like 'Here is...', 'Based on...', etc.
```

If one still appears now and then, remove it in post-processing.